**I sent the beta header and figured I'd always get a token back when Claude stops early. Some responses have none. Bug?**

Tokens aren't guaranteed. In Resumable Messages (beta, header `resumption-2026-10-08`), the resumption token that continues a stopped turn is never issued in these cases:

- the request is a compaction request
- the resuming request wouldn't fit in the request size limit
- the resuming request wouldn't fit in the context window

Beyond those firm cases, a short response might not get a token, and other conditions can prevent one as well, so the list isn't exhaustive. For a stop at `max_tokens`, `server_timeout`, or `pause_turn`, the missing token is signaled by a `resumption` field of type `unavailable` in `stop_details`.